The arguments of `anthropic.NewToolResultBlock` in the Claude Go SDK come in a fixed order: the tool use ID, the content, and the boolean `isError`. What comes back is a `ContentBlockParamUnion` that needs no further assembly. When the tool succeeded, pass `block.ID` (the `tool_use_id` of the call being answered), the result string and `false`.

```go
result := fmt.Sprintf("%d", in.A+in.B)
toolResults = append(toolResults,
    anthropic.NewToolResultBlock(block.ID, result, false))
```

The integer sum is formatted as a string before it is handed over.